**Consumer versus B2B SDK configuration in Stytch**

Which tool an AI assistant calls to view or change SDK configuration in a Stytch Project depends on whether the configuration is Consumer or B2B. On the B2B side, `getB2BSDKConfig` retrieves it and `updateB2BSDKConfig` changes it. The Consumer side has its own pair, with `getConsumerSDKConfig` for reading and `updateConsumerSDKConfig` for updating. This split into two pairs is how the Stytch MCP Server, from the Claude marketplace's Stytch plugin, organizes its four SDK configuration tools.